When Claude needs to reach an external system from Claude Code, what it lacks is tools, and the thing that supplies them is an MCP server: an outside process or service that you can build in any language. Repeating the same instructions in chat is a different problem. Write those instructions in Markdown as a `SKILL.md` file for Claude to read, which shapes what it knows and does. That file is a skill.